**Q: I'm new to our company's Claude Team plan and want to try the redesigned projects. How do I get one started, and does someone have to enable it first?**

An Owner of your organization has to turn it on first. On Team and Enterprise plans, where Anthropic announced the redesigned Claude projects in beta on November 30, 2026, Owners can turn on projects in Organization settings > Projects as the Project coordinator setting rolls out. Once an Owner has done that, you open Projects in the sidebar, either on the web or in the Claude desktop or mobile app, and select New project. The Projects documentation covers setup and limits.